**Connector search toggle**

**Connector search** is a toggle under **Settings > Capabilities** on claude.ai or in the Claude desktop app, and it is on by default. Turning it off stops Claude from searching the Connectors Directory, its catalog of MCP servers, for connectors to suggest. In new chats, Claude also stops asking the user to choose a connector. Connectors stay connected while the toggle is off, and turning it back on brings suggestions back in new chats.